**What Token counting does not verify about an image**

Token counting, the Claude API endpoint that reports a request's token cost, handles images by estimation. It derives the cost from the image's dimensions and does not fully process the image. A successful response therefore gives you a token figure, but it does not establish that the image is within the request limits of the Messages API. The same image can be refused once you send it in a Messages request.